There seems to be nowhere to put a password. A Go developer at a property-management company is defining a Claude Managed Agents agent that files bugs on GitHub, and the struct that declares the MCP server is filled in with only a name and a URL.

That split is intended. The agent declares the MCP server with no auth, and the credentials live in a vault, a store of credentials for MCP server URLs. Each session attaches the vaults it needs through `VaultIDs` in `anthropic.BetaSessionNewParams`. These calls sit under the Go SDK's `client.Beta` namespace.

```go
// In anthropic.BetaAgentNewParams: no auth here
MCPServers: []anthropic.BetaManagedAgentsURLMCPServerParams{{
    Name: "github",
    URL:  "https://api.githubcopilot.com/mcp/",
}},
```

```go
session, err := client.Beta.Sessions.New(ctx, anthropic.BetaSessionNewParams{
    Agent:         anthropic.BetaSessionNewParamsAgentUnion{OfString: anthropic.String(agent.ID)},
    EnvironmentID: environment.ID,
    VaultIDs:      []string{vault.ID},
})
```

The field is a slice of strings, so a session can attach one vault or several.